**What are the rules for resending thinking blocks to Claude Haiku 5.5 in a multi-turn app? I keep hearing "append-only" and don't know what it covers.**

Append-only means that each new Messages API request adds turns at the end and leaves what was already sent unchanged. When you send thinking blocks back to Claude Haiku 5.5, that covers three parts of the request: `system`, `tools` and the earlier `messages`. Code that alters any of them between requests in a conversation needs reworking during migration.

A second rule concerns stored conversations. Replay each one through the account that produced it, not through a different account. If your storage mixes conversations from several accounts, record which account created each one so that the replay can use it.